**Q: We're wiring up MCP servers from a dozen internal teams, and the count is heading past 3,000 tools. Somebody told me agents top out around 50. What's the actual ceiling in the Claude Agent SDK?**

With tool search, your catalog can hold a maximum of 10,000 tools, so 3,000 fits. The figure you heard probably refers to something different: tool selection accuracy degrades when more than 30-50 tools are loaded into context at once. Tool search addresses that by withholding definitions and letting the agent search the catalog, loading up to five of the most relevant tools per search by default. It is on by default, but on unsupported models and Microsoft Foundry deployments hosted on Azure, the SDK loads all definitions upfront instead.